**Code review: a `_state.json` for an eval hill-climb**

This review concerns the state file of a `/claude-api hillclimb` loop, which improves a Claude-powered app round by round against a fixed eval. The team wants the pass rate to rise while cost holds. Their draft:

```json
{ "train": ["case_01"], "test": ["case_02"],
  "best": {"round": 1, "test_score": 0.55},
  "metrics": [
    {"id": "verbosity", "kind": "float", "better": "lower"},
    {"id": "pass", "kind": "float"}
  ] }
```

**Split keys.** The ids that divide cases into train and test belong in `train_ids` and `test_ids`. They are the only required content of the file. Since the report generator reads the tree directly, field names have to match exactly.

**`best.round`.** The team meant this entry to describe their baseline run. The index starts at zero and 0 denotes the baseline, so the value should be 0.

**Headline.** The report headlines the first metric of kind `binary` and falls back to `metrics[0]` when there is none. With `pass` declared as `float`, `verbosity` becomes the headline. The `metrics` list, like `perf_fields`, overrides what the report would infer from the data.

**Missing `goal`.** This field names the target, its direction and the metrics to hold, so that `best` is chosen against the goal and not blindly against the headline.

```json
{ "train_ids": ["case_01"], "test_ids": ["case_02"],
  "goal": {"target": "pass", "direction": "higher", "hold": ["cost_usd"]},
  "best": {"round": 0, "test_score": 0.55},
  "metrics": [
    {"id": "pass", "kind": "binary", "label": "Pass"},
    {"id": "verbosity", "kind": "float", "better": "lower"}
  ] }
```